**Q: We dropped a feature that another team was counting on. Going by the roadmap-update skill in Anthropic's product-management plugin, sharing the revised roadmap should be enough for them to notice, right?**

No, the skill asks for more than that. Showing the updated roadmap is one of its five steps for communicating a change, but the final step, "Acknowledge impact," asks who is affected and how. There it says: "Stakeholders who were expecting deprioritized items need to hear it directly." The team that was counting on your dropped feature fits that description, so they should be told about the change directly instead of being left to spot that the item is missing from the new plan.